**I'm writing a typed model for the Create Plugin response. Is it a 201 with just the new ID?**

No. A successful `POST /v1/organizations/plugins` call in the Plugins API returns HTTP 200 with a full Plugin object whose `type` is `"plugin"`. Its fields are `id`, `components`, `content_scan`, `created_at`, `created_by`, `description`, `display_name`, `latest_version_id`, `manifest_version`, `marketplace_id`, `name`, `organization_installation_preference`, `organization_installation_preference_inherited`, `owner`, `reach`, `served_version_id`, `served_version_pinned`, `type` and `updated_at`.

Allow null for `created_by`, `description`, `display_name`, `manifest_version`, `reach` and both installation preference fields. The Plugins API is available to Claude Enterprise organizations only, not to Claude Platform (Claude Console) organizations or organizations with HIPAA readiness enabled.